A two-person team that runs online language classes wants students to join video lessons from inside the school's own website. They work with Claude and are looking for guidance it can draw on while they build.

Anthropic's GitHub repository anthropics/knowledge-work-plugins holds a partner-built Zoom plugin, a Claude plugin for planning, building and debugging Zoom integrations. One of its skills, `zoom-meeting-sdk-web`, matches their goal. The file lives at `partner-built/zoom-plugin/skills/meeting-sdk/web/SKILL.md`, and it covers embedding Zoom meeting capabilities into web applications with the Zoom Meeting SDK for Web. It also includes setup for SharedArrayBuffer, which the skill says is needed for HD video, gallery view and virtual backgrounds. The plugin's README says to install the `zoom-plugin` directory as a local Claude plugin.